**I have limited time to harden our MCP tunnel namespace. Should I start by scrubbing the federation rule ID out of Helm's stored releases?**

Leave those alone. In a programmatic-access Helm install of MCP tunnels on Claude Platform (research preview), the `api.wif.*` values, such as `api.wif.federationRuleId` and `api.wif.organizationId`, are identifiers rather than secrets. Having them in Helm release-history Secrets is not a risk. Put your effort into the `mcp-tunnel` Secret that the setup component creates. It contains the tunnel token and the TLS private keys, which makes it the sensitive data at rest. Whatever your organization normally does to protect Kubernetes Secrets, apply it to the namespace where the chart is installed, `mcp-tunnel` if you followed the standard install command.